If one subagent in Claude Code should have a smaller auto-compact window, you can lower it in that subagent's own definition. The smallest token count allowed is `100000`, and larger counts are accepted too. Put the number in the `autoCompactWindow` field of the subagent file's YAML frontmatter, spelled exactly in camelCase, since Claude Code ignores unrecognized fields without reporting an error. Support for this setting starts with Claude Code v2.1.296.